A recipe-planning startup points its Claude Opus 5.5 service at `claude-fable-5-2` on the Claude API. Every call fails with a 400 `invalid_request_error`, even a one-line greeting. The organization happens to run under a legacy zero data retention arrangement, known as Legacy ZDR.

That arrangement explains the failures. Claude Fable 5.2 requires 30-day data retention, and it isn't available under Legacy ZDR unless Anthropic expressly authorizes it. No edit to the prompt will help, because the condition concerns the organization or workspace.

There are two ways forward: enable 30-day retention for a workspace, or contact the Anthropic account team. Any organization or workspace running Claude Opus 5.5 under Legacy ZDR should take one of these steps before switching the model ID. Otherwise, every Claude API request to Claude Fable 5.2 returns this error.